**Reaching privacy settings when Claude Code can't load them**

The page https://claude.ai/settings/data-privacy-controls on claude.ai holds the privacy settings, and it is the fallback for a user whose Claude Code session fails to fetch them. Open that address in response to the Claude Code message that signals the failure, which reads `Unable to fetch your privacy settings at this time`.